At a kitchenware marketplace, a test engineer wants her checks on the staff assistant to follow a consistent format. Her teammate wants to be sure that no listing changes before a person agrees to it.

The commerce-builder plugin for Claude Code, in the anthropics/commerce-agents repository, has a skill for each concern. `commerce-evals` holds rules for the case shape, the scorers, hostile fixtures, and the run pattern, which covers how she writes, scores and runs her cases. `commerce-merchant-operations` holds rules for staged changes, guardrails, host approval, metrics from tool results, and marketplace scoping. It matches her teammate's concern, since in the commerce-agents repository every merchant write is staged until a person approves it. A merchant agent is the one that staff use to run the back office. Both skills load when a conversation matches their description.